A technical lead named Hannah is splitting work between two engineers on a Zoom app with a custom video layout. One will write what runs for the person leading the meeting, the other what runs for everyone else. She needs to know what differs.

The architecture in the Immersive Experiences guide of the Zoom plugin for Claude (Anthropic's `knowledge-work-plugins` repository) shows one difference. The host controls the layout from a UI panel, while participants receive the layout via Socket.io or a backend.

The Layers API drawing calls match on both sides. Host and participants each call `runRenderingContext()`, call `drawParticipant()` for each participant at the same positions, and call `drawImage()` with the same background. They match because all participants must be in immersive mode and rendering the same layout. Hannah assigns the control panel to one engineer and the receiving side to the other.